A logistics company routes its model traffic through an internal gateway. Hannah, the platform engineer, is tired of handing out one shared secret and wants staff to sign in with their work accounts.

Claude Desktop v1.6889.0 (2026-05-08) added the MDM key `inferenceGatewayOidc`, an object describing the gateway's single sign-on identity provider over OIDC (OpenID Connect). The MDM name serves plist or registry deployment. For a local file or bootstrap remote configuration, the JSON form is `inference.credential.oidc`:

```json
{
  "inference": {
    "credential": {
      "oidc": {
        "issuer": "<string>",
        "authorizationUrl": "<string>",
        "tokenUrl": "<string>",
        "clientId": "<string>",
        "scopes": "<string>",
        "redirectPort": "<integer>",
        "bearerTokenType": "<id_token|access_token>",
        "appendOfflineAccess": "<boolean>"
      }
    }
  }
}
```

Hannah fills in her provider's issuer, URLs, client ID and scopes as strings. She gives `redirectPort` an integer and `appendOfflineAccess` a boolean, and she chooses either `id_token` or `access_token` for `bearerTokenType`.